**Q: My token script for Claude Desktop on 3P prints "Fetching token..." and then the token on the next line. Will the app just pick up the last line?**

No, remove that message from stdout. A credential helper, the executable that gives Claude Desktop on 3P its inference token, must write exactly one of two things to stdout: a single bare token or a JSON object. Banners, prompts, and log lines can't be mixed in. With a bare token, the whole trimmed stdout becomes the bearer token, not just the last line.

Send progress messages to stderr instead. Claude Desktop logs stderr for diagnostics and otherwise ignores it:

```sh
echo "Fetching token..." >&2
```

The helper must also finish with exit code `0`.